**Linux behavior of `CLAUDE_CODE_SUBPROCESS_ENV_SCRUB=1`**

On Linux, `CLAUDE_CODE_SUBPROCESS_ENV_SCRUB=1` does more than remove credentials from the environments of Claude Code subprocesses. It also places Bash subprocesses in an isolated PID namespace, which stops them from reading the environments of host processes through `/proc`. One side effect is that `ps`, `pgrep`, and `kill` can't see or signal host processes. A warning applies on Linux and WSL2: the scrub can also turn off the sandbox's list of credentials hidden by default.